**Lowering effort on a Microsoft Foundry retry: allowed?**

*I believed that any edit to `output_config` invalidates a Claude fallback credit token. I want to change only the effort.*

Effort is an exception on your platform. In the fallback credit beta, `output_config` must generally match the refused request, but on Microsoft Foundry, the Claude API and Claude Platform on AWS the retry can change the top-level `output_config.effort`, add it when it was absent, or remove it.

That freedom disappears in two situations:

- The token came from a message thread.
- The retry also has to leave out `thinking` or `output_config.task_budget`.

The rule names those three platforms only, so don't assume that it extends to Amazon Bedrock or Claude Models on Google Cloud.